**Q: Two OAuth questions about MCP servers in Claude Code. What happens when the server needs new permissions, and what happens when a token expires?**

For new permissions, called scopes in OAuth, the user may need to re-authorize the MCP (Model Context Protocol) server, according to the authentication reference in the plugin-dev toolkit's mcp-integration skill. Check the server's documentation to see which scopes it requires.

Expiration usually takes care of itself, because Claude Code refreshes the token automatically. If that refresh fails, Claude Code prompts the user to authenticate again.